Late on a Friday, a florist asks Claude for her weekly numbers, and her accounting connection answers with a login failure partway through. She still needs her online order figures before the weekend.

The report-builder skill in Anthropic's small-business plugin has a fallback for this. It applies when QuickBooks returns empty, returns a sync-in-progress state or returns an auth error. In any of the three cases, the skill tells Claude to mark the affected metrics with this label:

```
n/a — QuickBooks unavailable
```

Claude then continues with the other sources. Two things are ruled out: retrying the call in a loop, and asking the owner to reconnect in the middle of the report. The florist's report would show that label beside the ledger metrics while the figures from her other connected tools are filled in.